Anthropic's public finance plugin repository holds the five Anthropic-developed plugins (financial analysis, investment banking, equity research, private equity and wealth management) and also the partner-developed plugins from LSEG and S&P Global. A firm has two ways to use them. It can install the plugins directly, or it can treat them as a starting point and customize them for its own workflows, terminology and needs.